# Questions and answers on attribute shapes in the Claude Tag channel data source

These answers cover `anthropic_beta_claude_tag_slack_channel`, the Anthropic Terraform provider's data source for a Slack channel set up for Claude Tag. Its `settings` block holds setting values, and its `sources` block names the settings level behind each one. Both blocks are read-only.

**Which attributes have no documented fields inside them?**
The four options under `settings.reply_mode` list none: `always_awake`, `automatic`, `mention_only` and `thread`. Under `sources.enabled` and `sources.environment_id`, the `default` and `slack_default` levels also list no nested fields in the documented schema.

**What does the `slack_channel` level contain?**
Under both `sources.enabled` and `sources.environment_id`, it carries a read-only string named `slack_channel_id`. The value is the channel's identifier and starts with `slch_`, the same prefix as the data source's `id` argument.

**Why is `sources.instructions` a list?**
Instructions for Claude add up across settings levels, so several levels can contribute text. The attribute is therefore an Attributes List instead of one object. It names each contributing level, broadest first, in the order their text is joined.

**What does that list hold when no level sets instructions?**
It is empty.

**When does `sources.reply_mode` point at the channel?**
It does so when the channel stores a reply mode, the setting for how Claude takes part in the channel. A stored reply mode can be changed but never cleared.

**What appears there for a channel with no stored reply mode?**
With `include_inherited=true`, the level is `default`. The `include_inherited` argument asks for the settings that apply in the channel once the levels above it are taken into account, but no settings level passes a reply mode on.